**Organization settings > Roles (Claude Enterprise)**

Organization settings > Roles is where Claude Enterprise admins control connector access for each custom role. A custom role there has a Connectors tab, and on that tab the tools belonging to a connector can be marked as allowed or blocked. Anthropic's changelog illustrates the tab with the Asana connector, showing Asana tools set to one state or the other for a single role.